**How do teams usually tune their Inference hooks policy against real usage before anyone gets blocked?**

They run shadow mode. Inference hooks, available to Claude Enterprise organizations, hold what you choose to check until your AI security server returns an allow or deny verdict. In shadow mode your server still receives everything you chose to check and answers exactly as it would under enforcement, so you can study those verdicts on live traffic and adjust your rules. A deny blocks nothing, and a request goes on to the model even when your server can't be reached. There is one exception: with **Check files** on (file checks are in beta), a few files are still refused, for example if Anthropic can't read your organization's settings.